A theater technician who codes on the side wants Claude Opus 5.5 to fire lighting cues in the desktop control software during live shows, clicking each one at the moment an actor hits a mark.

Claude's computer use tool (`computer_toolset_20260801`) can operate such software, since it gives Claude screenshots and mouse and keyboard control while the technician's application runs each call. Live cues are a poor match, though: computer use latency might be too slow compared with a person doing the same actions by hand.

The tool suits work where speed isn't critical, such as background information gathering or automated software testing, carried out in a trusted environment. So he changes the plan. Between performances, on a machine he controls, Claude steps through the cue list after each software update and reports anything that looks wrong. A human keeps running the cues on show night.